**Questions about forecasting credits on the Claude for Government Analytics page**

The credit panel discussed here appears only in the **Self-managed tiers** view.

*What rate does the forecast assume?*
It uses the billing account's 7-day pace. That is the average daily spend over the trailing 7 days, with all of the account's active organizations added together.

*What does the runway tell me?*
It estimates roughly how many days of credits are left at that pace, allowing for any upcoming expiry that the panel displays. If it reads "until your credits expire", expiry will arrive before spending uses up the remaining credits.

*What are the markers on the Credit burndown chart?*
The chart plots the balance and marks the days when credits were added and the days when credits expired.

*Why does the projected line fall suddenly?*
The projection runs at the 7-day pace toward the estimated $0 date. On the last day that the credits shown as expiring can be used, it steps down by the amount that would go unspent.

*Can I download the underlying history?*
Anyone who sees the credit panel gets two additional entries in the **Download** menu. **Credit burndown** is a CSV of the account's daily spend, and **Credit top-ups** is a CSV of the credits added.

*I selected the 24 hours window. Why does the burndown file cover a month?*
The credit files keep their own date ranges. **Credit burndown** spans the last 30 days, and it extends to 90 days when the **90 days** window is the one selected.